Tariq is a platform administrator setting up an outbound proxy for his university's IT group. The proxy strips any request header it doesn't recognize, and a developer needs it to carry calls that fetch the group's memory stores from the Claude API.

Those calls go to the beta List Memory Stores endpoint, `GET /v1/memory_stores`, which accepts three optional Anthropic headers:

- `anthropic-version`, a string; sample requests send `2026-10-21`.
- `anthropic-beta`, an array of beta names; sample requests send `agent-memory-2026-07-22`.
- `anthropic-workspace-id`, a string; the sample request for Claude Platform on AWS includes it.

Tariq adds all three to the proxy's allowed list. Authentication travels separately: a direct call to `https://api.anthropic.com/v1/memory_stores` sends `Authorization: Bearer $ANTHROPIC_API_KEY`, so that header has to pass through as well.